Gareth, a marketing analyst, hears that IT has "added BigQuery to Claude," yet he has done nothing on his own laptop and doesn't know where to start. He also wonders whether he'll have to sign in to Google again each time his access token runs out.

His company runs Claude Desktop on third-party inference, and the admin has published Google's BigQuery MCP server as a managed entry. Each user still connects personally. Gareth opens **Plugins** in Claude Desktop, finds **BigQuery** under **From your organization**, and clicks **Add** next to it. Google's consent screen appears in his browser, and he approves it.

Repeat sign-ins aren't needed for token renewal. Claude Desktop automatically asks Google for offline access, so the token refreshes in the background. Gareth doesn't have to request or configure that himself.